A Home Screen widget made by Claude in the Claude mobile app can use a connector or websites, and it can ask Claude. It can do these things even when the Claude app is closed. The condition is permission: the widget gains these abilities after the user allows access. The Claude changelog described this behavior on December 14, 2026, for the beta on iPhone, iPad, and Android.